An in-house lawyer at a newly merged company has an outdated list of trademarks and patents and would rather regenerate it from scratch than patch it line by line. The `/ip-legal:portfolio` skill in the IP Counsel plugin of Anthropic's claude-for-legal repository covers this with Mode 1, called Initialise. It runs when no register exists, or when `--rebuild` is given. The register is the file `portfolio.yaml`, which lists assets and their deadlines.

Initialise has three steps. First, Claude determines where the portfolio data will come from, and it begins by reading `~/.claude/plugins/config/claude-for-legal/ip-legal/CLAUDE.md`. Second, it computes deadlines for each asset. Third, it writes `portfolio.yaml` at the config path and shows a summary. Because her register already exists, the lawyer uses `--rebuild`. A colleague starting with no register at all would go through the same three steps.